**Monitoring Claude Code background work from a script**

A status bar, a scheduler or a supervising Claude session needs to see sessions even after their processes exit, and it needs three values per session: `state`, `status` and `waitingFor`. Claude Code supports this through one route, which is running the following command repeatedly and parsing its JSON array:

```bash
claude agents --json --all
```

The `--all` flag is what keeps sessions with exited processes in the list. Background sessions are those shown in agent view, a research preview feature.